**The `AcademyEnrollment` object**

`AcademyEnrollment` is the object type in the `data` array that the Claude API's List Academy Enrollments endpoint returns. Its fields are `type` (`"academy_enrollment"`), `id` (a tagged ID prefixed `acen_`), `actor`, `badge_issued_at`, `course_id`, `course_title`, `created_at`, `status` and `updated_at`. The endpoint serves Claude Enterprise organizations without HIPAA readiness enabled and accepts an Admin API key with `read:academy`.

```json
{
  "id": "acen_01HXYZABCDEFGH",
  "actor": {
    "email_address": "user@example.com",
    "type": "user_actor",
    "user_id": "user_01WxYzAbCdEfGhJkMnPqRsTu"
  },
  "badge_issued_at": "2026-12-08T18:04:10Z",
  "course_id": "acco_tk9do23ky8ac",
  "course_title": "Claude Code 101",
  "created_at": "2026-12-03T16:20:00Z",
  "status": {
    "type": "enrolled"
  },
  "type": "academy_enrollment",
  "updated_at": "2026-12-08T18:04:10Z"
}
```